`deploymentMode` is a Claude Desktop configuration key that can stop users from switching a device between the app's two modes. Claude Desktop on 3P (third-party inference) runs on the inference provider or bootstrap server in the organization's configuration, and standard Claude Desktop has users sign in to claude.ai. An administrator sets the key in the managed source, such as an MDM profile or registry policy, to `3p`, `1p` or `any`. It requires Claude Desktop 4.16336.0 or later.